**Q: Our RCP denies `kms:*` to outsiders. We're adding an EFS storage bucket to a Claude Platform workspace that also has a customer-managed key. How many keys and Anthropic accounts are involved?**

Two of each. With customer-owned storage in Enterprise Frontier Safeguards (EFS, in beta), the bucket has its own KMS key as its default encryption key, and that key encrypts what Anthropic writes to the bucket. Anthropic works with it through IAM roles assumed from account `804820989669`.

The customer-managed encryption key attached to the workspace is a separate key. When it lives in AWS KMS, Anthropic calls it from account `915198916910`. Because your resource control policy (RCP) statement denies AWS KMS actions, add `915198916910` to its exception alongside `804820989669`.